**Before you click: consequences of three workspace menu items**

The Claude Console puts several workspace operations behind **More actions** menus (three dots). They look alike, yet their effects on a Claude Platform workspace range from cosmetic to permanent.

**Edit details** changes a workspace's name or color. Select the workspace in the list, open its menu, choose **Edit details**, update the value and save. The organization's default workspace is the exception: renaming, archiving and deleting are all unavailable for it.

**Remove member** sits at the end of a person's row on the Members page, and **Remove** confirms it. What it removes depends on the **Workspace** dropdown on that page. With a specific workspace selected, the person leaves that workspace. With **All** showing, the person leaves the organization.

**Archive workspace** deactivates a workspace, and there is no way to undo it. Consider a workspace called "Prototype" that two jobs still call:

- The first job uses a Developer API key created for Prototype. That key is archived within seconds, along with every other key created for the workspace.
- The second job uses a key scoped to the organization and chooses Prototype with a workspace ID header. That key can no longer act in Prototype.

Records survive the archive. Prototype's historical data remains for reporting, and the Admin API still returns its keys in listings, marked as archived. The Claude Code workspace carries an extra consequence, because archiving it disables Claude Code sign-in through Console billing for the whole organization.